To stop clients from requesting more permissions than a resource needs, an MCP server can state the required scopes up front. The 2026-07-28 Model Context Protocol specification, which covers authorization on HTTP-based transports, recommends this at SHOULD level as an application of least privilege, since clients get immediate guidance on what to ask for. The place to put those scopes is a `scope` parameter in the `WWW-Authenticate` header, as RFC 6750 Section 3 defines it.